The embedded C2PA manifest, the signed Content Credential that the Claude API adds to supported media from the code execution tool, takes up a few kilobytes. As a result, the file you download through the Files API has a different size and a different checksum than the version that exists inside the container. What a viewer sees in the file is unchanged.